**Our repo has a test suite. Where does it fit with Claude's edits?**

*We let Claude refactor modules via the text editor tool on the Messages API. Is running the tests afterward overkill, given that Claude read the file before changing it?*

It's the recommended next step. Once Claude has modified a file with `str_replace_based_edit_tool`, verify the result by running tests, or by confirming in some other way that the code still behaves as expected. The tool is client-side and runs in your environment, so your application performs this check.

For Python files there is also a simple check that needs no test suite: parse the file with `ast.parse` to catch syntax errors.

```python
import ast

with open(file_path, "rb") as f:
    ast.parse(f.read(), file_path)
```

That snippet looks for syntax errors only, so keep the tests for checking behavior.